Over two years a wedding photographer named Owen has built up several databases in Zite. He would like to see them all, start a fresh one for next season, and get rid of an old test one, working through Claude.

The Zite plugin for Claude, listed in the Claude marketplace, has three tools at the database level: `list_databases`, `get_database` and `create_database`. By their names, they list the databases, fetch one database and make a new one. That matches Owen's first two goals, seeing what exists and starting next season's database.

His third goal has no matching tool. The Zite plugin's tool list includes nothing for updating or deleting a database. Update and delete tools do appear for tables, fields and records, such as `delete_table`, but none appears for a whole database.